"Who's using this" is a heading in the practice profile, the team document that the cold-start interview writes for Anthropic's commercial-legal plugin (claude-for-legal repository). It has two fields. The Role field takes one of three values: "Lawyer / legal professional," "Non-lawyer with attorney access," or "Non-lawyer without attorney access." The Attorney contact field holds a name, a team, an outside firm or N/A, and the template says to fill it in if the user is a non-lawyer.